**Ramp: what a report may read**

Ramp holds more than card spend, according to the report-builder skill in Anthropic's Small Business plugin. It carries real business and treasury account balances with history, vendor bill detail, and natural-language spend analytics. The skill uses Ramp strictly for reading. Ramp has write actions as well, namely approving or rejecting a bill and marking a bill ready to sync, but the skill assigns these to the plugin's `ap-processor` skill and says they never belong to a report.